Holding a currency position for one month or for a full year can pay differently, and a portfolio manager at a pension fund wants to see which horizon looks best before choosing one.

The LSEG Financial Analytics Plugin's `/analyze-fx-carry` command (GitHub repository anthropics/financial-services) maps the full carry curve rather than stopping at one forward. It tells Claude to call `fx_forward_curve` for the currency pair in two stages: list, then calculate. Claude then presents the carry profile across tenors, the forward maturities, from ON (overnight) through 1Y. For those tenors it shows three measures: forward points, annualized carry and cumulative carry. The command also asks Claude to identify the sweet-spot tenor on that curve. The result appears in the final report as a carry term structure table.